A `tool_use` content block is how a response to a Claude API Message Batch request (a Messages request sent in bulk through the beta `POST /v1/messages/batches`) represents the use of a client tool defined in `tools`. It carries an `id`, the tool's `name` and an `input`:

```json
{"type": "tool_use", "id": "toolu_01D7FLrfh4GYq7yT1ULFeyMV", "name": "get_stock_price", "input": {"ticker": "^GSPC"}}
```

The developer runs the tool with that input and can send the outcome back in a subsequent `user` message as a `tool_result` block, whose `tool_use_id` repeats the `id` above:

```json
{"type": "tool_result", "tool_use_id": "toolu_01D7FLrfh4GYq7yT1ULFeyMV", "content": "259.75 USD"}
```